**Could someone show a minimal Python script for the Claude Agent SDK with all my skills switched on?**

This one lets Claude invoke every discovered Agent Skill and pre-approves `Read`, `Write` and `Bash`, tools that skills commonly need:

```python
import asyncio
import os

from claude_agent_sdk import query, ClaudeAgentOptions


async def main():
    options = ClaudeAgentOptions(
        cwd=os.getcwd(),
        setting_sources=["user", "project"],
        skills="all",
        allowed_tools=["Read", "Write", "Bash"],
    )

    async for message in query(
        prompt="Help me process this PDF document", options=options
    ):
        print(message)


asyncio.run(main())
```

Here `setting_sources` loads skills from the user and project locations on disk, and `skills="all"` enables whatever is found. Because `cwd` is set to the process's current working directory, run the script from inside a project that has a `.claude/skills/` directory there or in any parent up to the repository root.